**Q: I'm writing a runbook for our Azure-to-Claude federation. Which error codes signal that nobody registered the audience?**

List two codes, both attached to a "resource not found in tenant" error. Which one shows up depends on the endpoint that received the token request:

| Code | Returned by |
| --- | --- |
| `AADSTS50001` | The managed identity endpoints |
| `AADSTS500011` | The Entra token endpoint |

They differ by only a trailing digit, so copy them carefully. Both appear when the Claude API audience is missing from your Microsoft Entra tenant, because Entra refuses to issue tokens for an audience it doesn't have. The runbook's fix is to create the app registration that represents the Claude API audience, along with its service principal.